**`claude --model` and other Claude Code cost controls**

The `--model` option selects the model Claude Code uses, and switching from Opus to Sonnet with it saves costs on automated workflows such as security reviews:

```bash
claude --model <alias|name>
```

The Claude Console adds further controls. You can monitor usage in the dashboard, set appropriate rate limits, and view spend per API key. Workspaces allow more granular spend limits for different user groups.